**Q: Zoom Meeting SDK has "raw recording" and "raw streaming." I assumed streaming gets you different data than recording. Is that right?**

No, the data is the same. According to the Windows raw video capture guide in the partner-built Zoom plugin (in Anthropic's knowledge-work-plugins repository), both methods give identical raw data access: YUV420 video and PCM audio. They are the two ways to reach raw data in the Zoom SDK, and they differ in which permission they rely on and which consent dialog accompanies the capture. Raw Recording depends on local recording permission and captures data with a "recording" consent dialog. Raw Streaming depends on live streaming permission and captures data with a "streaming" consent dialog.